An application that needs streamed output from the Claude API cannot get it through batch processing. Requests submitted to the asynchronous Message Batches API are not allowed to set `stream`; their results are retrieved later instead. Developers using the Anthropic Python SDK see the same restriction in the type used for a batch request's `params`, which is `MessageCreateParamsNonStreaming`.

```python
from anthropic.types.message_create_params import MessageCreateParamsNonStreaming
```